Calling Claude and managing an organization take different keys on Claude Platform. Organization management is the job of an Admin API key. For calls to Claude from a tool that insists on a key, or from a server that can't use an identity provider, you create a secret in the Claude Console and attach it to each request. That secret is a Developer API key. Before creating one, check whether a keyless authentication method fits, because Claude Platform offers methods that don't use a key.